Four things get recorded before a skill ships under Anthropic's single agent loop kit. The first is an owner, who must be a named person. The second is the path of the eval that covers the skill. Third comes the result of a with-and-without test, which scores the eval run with the skill and without it. Last is the subagent or prompt that the skill came from, given as its path at the commit before the fold, the step that turned it into a skill. These items form the "Before this ships" HTML comment ending `skill/templates/skill-template.md` in anthropics/single-agent-loop-kit.